**Q: Which fields about connector-supplied skills does Anthropic store outside our Claude Enterprise key? I need the precise list.**

Two records are involved, and both arise once an owner turns on skills from connectors.

The first is the cached skill list that Anthropic keeps for each connector. It holds each skill's frontmatter, such as its name and description, along with the paths, sizes, and hashes of its files.

The second is the saved approval. When a user selects **Always allow** to let Claude load a connector's skill, Anthropic saves that choice for the user with the connector's ID and the skill's name and version.

Both are encrypted with Anthropic's key. They are the two exceptions for connector-provided skills to the rule that customer-managed encryption keys (CMEK) cover chat content, skills and plugins included.